`rent-roll-compare` is a skill in the Radix Underwriting plugin for Claude. It takes two rent rolls (lists of a property's units, leases and rents) for the same Radix deal, at two as-of dates, and reports what changed. The report includes occupancy, move-ins and move-outs, renewals vs. new leases, lease trade-out (the rent difference between an old lease and its replacement), rents vs. market, and concessions.